**Changing or removing a Zoom Phone common area**

Changing the pin code of a Zoom Phone common area needs no dedicated granular OAuth scope: "Update common area pin code" uses `phone:update:common_area:admin` or `phone:update:common_area:master`, exactly as "Update common area" does. Removing the common area through "Delete a common area" uses `phone:delete:common_area:admin` or `phone:delete:common_area:master` instead. The mapping is given by the granular scopes reference that ships with the partner-built Zoom plugin in anthropics/knowledge-work-plugins.